**Disabling a plugin enabled earlier in the same Claude Code session**

Disabling a plugin that was enabled earlier in the session makes Claude Code restore the previous request shape. Prompt caching matches the start of each request, called the prefix, against recently processed content, so the restored request can line up with an entry cached before the plugin was turned on. If that prefix is still within its cache lifetime, the next request reads the older cache entry and skips the rebuild.